Up to 256 repositories can have Claude working on their pull requests through PR Steward. An administrator planning a wide rollout should count against that number, since PR Steward is enabled one repository at a time through the **Steward** setting on the **Claude Ship** page. In each repository where it's on, PR Steward addresses review feedback with commits and attempts to repair failing checks and merge conflicts.